A service account key is a Claude Developer API key that acts as a service account. It is made in the Claude Console by selecting a service account under **Linked account**, the setting for who the key acts as. Only organization admins can make that selection, which means only they can create service account keys in the Console.